**A sales leader's week with Anthropic's sales plugin: an illustrative timeline**

This schedule is an example built on the sales plugin in Anthropic's knowledge-work-plugins GitHub repository.

**Beforehand.** The team's admin reviews connector permissions, the settings that control what runs. Each connector can allow, ask or block each of its tools, and the plugin's README says that skills never exceed those settings. Because the leader wants scheduled runs, such as a morning briefing and a weekly deal signals digest, the admin follows the README's advice and sets send, post and write tools to **ask**. Nothing then goes out or changes without a person's approval.

**Monday.** The leader runs `team-pipeline` to see the team's pipeline by rep and stage, with at-risk deals and coaching moments.

**Tuesday.** A 1:1 with a rep is coming, so `rep-context` gathers that rep's pipeline, recent activity and areas where help may be needed. These two leader skills belong to the six "Pipeline and forecast" skills, alongside `pipeline-review`, `crm-hygiene-check`, `forecast` and `win-loss-review`.

**Wednesday.** Attention moves to the three "Customers" skills. First is `renewal-radar`, which lists upcoming renewals with timing, risk and uplift potential.

**Thursday.** For a quarterly business review (QBR), `customer-health` checks relationship, engagement, risks and value delivered. The leader adds direct, attributed customer quotes on a chosen topic, which `customer-voice` draws from call transcripts and email.

**Friday.** A skill reaches a write tool that the admin has blocked. It carries on working and hands over a checklist to apply by hand.